Calling all linked organizations at the same instant made a coffee-subscription company's security job quick, until some calls came back with 429 and the job recorded those organizations' controls as altered.

In the Compliance API's daily Security posture check, calls to the endpoint should be paced and a 429 handled as the 429 Too Many Requests guidance describes. If an organization's calls still fail after the retries, it is simply not read on that run. A failed call is not a change.

This also affects pending verdicts. A Look into verdict is generally acted on when the next run that reads the organization shows it again. A run that did not read the organization neither counts toward that wait nor restarts it, so the job should carry the pending verdict forward untouched.